Finance asked the engineer behind a museum audio-guide app to cut its Claude API spend. The Python backend resends the full exhibit catalog with every visitor question, runs everything on one model, and learns the cost only from the invoice.

Three strategies match those three habits.

1. **Cache repeated context.** Prompt caching lowers the price of content that is sent again. Passing `cache_control={"type": "ephemeral"}` to `client.messages.create(...)` caches the last cacheable block. The first request pays full cost, and later ones pay less for the cached portion.
2. **Choose the right model.** Input/output prices per 1M tokens are $4.00/$20.00 for `claude-opus-5-6` (the default for most tasks), $2.00/$10.00 for `claude-sonnet-5-6` (high-volume production) and $0.10/$0.50 for `claude-haiku-5-5` (only simple, speed-critical tasks).
3. **Count tokens first.** `client.messages.count_tokens(...)` returns `input_tokens`, which multiplied by the model's input price estimates input cost before sending.